With the Greptile plugin installed, a Claude Code user can run a Greptile code review on the branch they are currently working on. Greptile is an AI code review agent for GitHub and GitLab. The same plugin also lets the user search their organization's knowledge base and coding patterns, and both actions are carried out directly from Claude Code.